# Long-lived notification streams in MCP: `subscriptions/listen`

Most exchanges in the Model Context Protocol (MCP) specification version 2026-07-28 can be pictured as a question and an answer. `subscriptions/listen` behaves differently from such one-off requests. It opens a long-lived stream that runs from the server to the client, and the server keeps delivering notifications on it until the client cancels it. In this version of the specification, it is the replacement for two earlier mechanisms: the former `resources/subscribe` RPC and the HTTP GET endpoint.

The client controls what travels on the stream. Its request includes, in `params`, a `notifications` filter that names the wanted event types, and the server MUST NOT send any notification type that the client did not explicitly ask for.

| Filter field | Type | Notification received |
| - | - | - |
| `toolsListChanged` | `boolean` | `notifications/tools/list_changed` |
| `promptsListChanged` | `boolean` | `notifications/prompts/list_changed` |
| `resourcesListChanged` | `boolean` | `notifications/resources/list_changed` |
| `resourceSubscriptions` | `string[]` of resource URIs | `notifications/resources/updated` for those URIs |

None of the four fields is required. Leaving one out has the same meaning as declining that notification type.

The following request asks to be told when the server's tools change and when one configuration file is updated:

```json
{
  "jsonrpc": "2.0",
  "id": 1,
  "method": "subscriptions/listen",
  "params": {
    "_meta": {
      "io.modelcontextprotocol/protocolVersion": "2026-07-28",
      "io.modelcontextprotocol/clientInfo": {
        "name": "ExampleClient",
        "version": "1.0.0"
      },
      "io.modelcontextprotocol/clientCapabilities": {}
    },
    "notifications": {
      "toolsListChanged": true,
      "resourceSubscriptions": ["file:///project/config.json"]
    }
  }
}
```

Because `promptsListChanged` and `resourcesListChanged` are absent here, the server is not allowed to put prompt-list or resource-list notifications on this stream, even if those lists change while it is open.